Pick `us-east-2` as the region when you want to see Anthropic assuming your IAM roles, because the view covers only one AWS region at once. This concerns Amazon S3 buckets used as customer-owned storage in the Enterprise Frontier Safeguards beta. Every role assumption is recorded in your own account with a source identity that names the kind of work and follows each later call in the session. The records stay for 90 days without any setup, in AWS CloudTrail **Event history**.